A project manager at a construction firm tags @Claude in the channel she shares with a subcontractor and gets no help, although the same request works fine in her team's internal channel. The subcontractor's people joined the Slack workspace as guests.

The likely cause is a default in Claude Tag, the Slack integration available in beta on Team and Enterprise plans. Channels that include Slack guests are governed by their own setting, **Allow Claude to respond to guests**, and it starts on **Restrict**. Restrict blocks Claude from those channels entirely, so Claude does not work there until the setting changes.

She needs to ask a Primary Owner or Owner of the Claude organization, since only those roles can set up Claude Tag's access and channels. They can switch the setting to **Channel only** or **Allow**, and both options let Claude reply in a channel with guests.